Besides letting Claude choose its thinking depth, adaptive thinking on the Claude API interleaves thinking with tool use. Interleaving means that thinking is placed between tool calls: Claude can call one tool, think, and then call another. This happens automatically for an agent whose requests include the setting below, on models that support adaptive thinking.

```
thinking: {type: "adaptive"}
```